`handler: runc` is one line of the RuntimeClass that puts self-hosted Claude Managed Agents sandboxes on the standard container runtime in Kubernetes. The whole definition is saved as `runc.yaml`:

```yaml
apiVersion: node.k8s.io/v1
kind: RuntimeClass
metadata:
  name: runc
handler: runc
scheduling:
  nodeSelector:
    cma.anthropic.com/sandbox-node: "true"
  tolerations:
    - key: cma.anthropic.com/sandbox-node
      operator: Equal
      value: "true"
      effect: NoSchedule
```

Create the class by running `kubectl apply -f runc.yaml`. Leave the `scheduling` block in the file. If it is missing, sandboxes can run beside your other workloads.